An `assistant` message can precede a mid-conversation system message in the Claude API under exactly one condition: the assistant message ends in server-tool use. In every other case, the `{"role": "system", ...}` entry, which delivers operator instructions inside `messages` once a conversation is running, has to come after a user message. An assistant turn that closes with ordinary text is therefore not a valid predecessor. The rule applies on models that support mid-conversation system messages; other models reject the system role in `messages` with a 400.